Turning Claude on for a Slack channel under one workspace can matter in another workspace too. Take two workspaces in an Enterprise Grid that both have the channel: the Claude Tag API returns `"enabled": false` for it under the first, and Claude is turned on for it under the second. Claude can be on in that channel because of the second workspace's setting. This gap in audits through the Claude Tag API (beta, Claude Enterprise organizations only) concerns channels shared across Grid workspaces.